**What the Claude Agent SDK is**

An agent, in the sense the Claude Agent SDK uses the word, is an application that is handed a task and works out how to finish it. It plans its own steps, and along the way it calls tools that read files, run commands, or edit code.

The Agent SDK offers Claude Code as a library for building production agents of this kind. The tools, the agent loop, and the context management that power Claude Code become programmable from two languages, Python and TypeScript.

Several Claude Code capabilities come with the library:

- **Built-in tools** let the agent read, write, and edit files, run commands, and search the web.
- **Permissions** decide which of those tools run automatically and which wait for approval.
- **Hooks** run your custom code at key points in the agent lifecycle.
- **Subagents** are specialized agents spawned to handle focused subtasks.
- **MCP**, the Model Context Protocol, connects external tools and data sources.
- **Sessions** maintain context across exchanges, and a session can be resumed or forked later.

A bug-fixing agent shows how these fit together. It reads source files and runs commands with the built-in tools, then edits the faulty code. Permissions determine whether that edit goes ahead on its own or needs approval first. A narrow piece of the investigation can go to a subagent, and data that lives outside the project can arrive through MCP. If the work continues in a later exchange, the session carries the context forward.